A federation rule in the Claude API, represented in the beta API as a `BetaFederationRule` object, is an authorization rule that binds an external OIDC identity to Anthropic. It evaluates its match conditions and then mints an OAuth access token for the resolved target. The minted token is scoped to a single workspace, which must be one where the rule is enabled. If the rule is enabled for several workspaces, the caller selects the workspace at exchange time.